**Scripting your own tunnel provisioning**

A team that wants a custom provisioning workflow for MCP Tunnels (private beta) can send HTTP requests to Anthropic itself. Whatever the operation, each call needs `Authorization: Bearer $API_TOKEN`, `anthropic-version: 2023-06-01` and `anthropic-beta: mcp-tunnels-2026-02-24`. A request that lists tunnels shows all three in place:

```shell
curl https://api.anthropic.com/v1/tunnels \
  -H "Authorization: Bearer $API_TOKEN" \
  -H "anthropic-version: 2023-06-01" \
  -H "anthropic-beta: mcp-tunnels-2026-02-24"
```

The interface being called is the Tunnels API.